**Did StudyFetch start out on another AI model and move over to Claude later?**

No. StudyFetch chose to build its platform with Claude from the start, according to Anthropic's case study on the company. Two things drove the choice: Claude's natural communication style and its ability to handle large amounts of educational content. Esan Durrani, StudyFetch's CEO and co-founder, said: "We saw immediately that Claude sounded much more human than other AI models." He explained that tone matters for an AI tutor because students need to feel comfortable engaging with it. In his words, StudyFetch's tutor, Spark.E, "needs to sound friendly and natural—not like a robot."